Out of habit from another framework, a developer on a car-wash booking agent drafts `level: warning` and `format: logfmt` for a self-hosted Claude Managed Agents server. The aim is a quiet, machine-readable log, but neither word is among the server's values.

`logging.level` (`CMA_LOGGING__LEVEL`) takes `debug`, `info`, `warn`, or `error`. It names the lowest level that gets logged, so `warn` keeps warnings and errors and leaves out the two levels below. `logging.format` (`CMA_LOGGING__FORMAT`) takes `text` or `json`. The defaults are `info` and `text`. The corrected settings file reads:

```yaml
logging:
  level: warn
  format: json
```

An environment variable overrides the file, so a leftover `CMA_LOGGING__LEVEL` would win over this `warn`. The change takes a server restart, followed by a check that the server started.